**A response that requests a server call but shows no output for it**

Sometimes Claude's response includes a call to a server tool or an MCP connector tool, yet the output is absent. The call hasn't been lost: the Claude Messages API executes it upon receiving your next request. What that request should contain, in an application with async tools, depends on whether `stop_reason` is `pause_turn`, `tool_use`, or something else. To recognize the situation, compare identifiers. The `id` of the `server_tool_use` or `mcp_tool_use` block appears in no later block of that response as `tool_use_id`.